**Where does rate_limit_id come from?**

*We manage two Claude organizations. I want to update workspace limits in both. Where do I get the `rate_limit_id` for the URL, and can I hardcode one for both?*

Don't share it. These `rlt_...` IDs differ among organizations, so look them up separately in each one you manage.

The Rate Limits API (Admin API) gives you two places to find the value for `POST /v1/organizations/workspaces/{workspace_id}/rate_limits/{rate_limit_id}`. In the organization rate limits list, use the `id` of the group's entry. In the workspace list, the group's entry carries it in a field called `rate_limit_id`. Either one identifies the rate limit group you want to change. Take care not to pick up the nested `group.id`, which starts with `rlg_` and is a different identifier.